**A managed MCP server shows as needing authentication, or returns 401 or 403**

In Claude Desktop on 3P, a managed MCP server can be marked as needing authentication because the program that supplies its request headers failed during the connection attempt. Had that program failed on a connection that was already open, the app would have carried on with the headers it held. An HTTP 401 or 403 answer from the server makes the app run the program again, and one retry of the request follows, but only when the new headers differ from the old ones. The program in each case is the entry's `headersHelper`.